Marco, an operations manager, copies to-dos out of his inbox into a spreadsheet every morning. A week later he can rarely find the message that a given row came from.

The Task Board in the email agent demo (anthropics/claude-agent-sdk-demos repository) fits this habit. It is an example of the demo's UI State and Components System, and tasks reach it in two ways. Marco can ask the agent in plain language:

```
Create a task to review the quarterly report, high priority, due next Friday
```

Tasks can also appear automatically, because the system can extract action items from emails. Such tasks link back to their source emails, which solves his lost-message problem. The board is organized Kanban-style, in three columns named To Do, In Progress and Done.